`max_tokens` has a special use at its minimum value in the beta Claude Messages API. The parameter normally sets the maximum number of tokens to generate, and when it is `0`, a request to `POST /v1/messages` populates the prompt cache and generates no response. The value `0` is valid, since the minimum for the parameter is 0.

```json
{"max_tokens": 0}
```